**I'm writing a parser for Claude Messages API responses. What top-level fields should I expect back?**

The response is a JSON object. Here is an example from a request to `claude-opus-5-6`, with the reply text shortened:

```json
{
  "model": "claude-opus-5-6",
  "id": "msg_013mHbppMPd2PrVJzGMZPt2D",
  "type": "message",
  "role": "assistant",
  "content": [{"type": "text", "text": "..."}],
  "stop_reason": "end_turn",
  "stop_sequence": null,
  "stop_details": null,
  "usage": {"input_tokens": 21, "output_tokens": 305}
}
```

You get `model` and `id`, then `type` set to `"message"` and `role` set to `"assistant"`. The reply is in `content`. Three stop fields follow: this particular response has `stop_reason` equal to `"end_turn"`, and both `stop_sequence` and `stop_details` are `null`. Token counts appear under `usage` as `input_tokens` and `output_tokens`.